# Classic projects and new projects compared in the Claude Enterprise Analytics API

Two different things are called a project in Claude, and the Claude Enterprise Analytics API reports each one separately.

| | Classic project | New projects experience |
| --- | --- | --- |
| What it is | A bundle of chats | One ongoing conversation in which Claude coordinates related work and starts a thread for each task |
| Usage endpoint | `/v1/organizations/analytics/apps/chat/projects` | `/v1/organizations/analytics/projects` |
| ID prefix | `claude_proj_` | `chan_` |
| Count field | `distinct_conversation_count` | `distinct_session_count` |
| ID accepted by the project filter on user activity | Yes | No, a 400 error results |

Request-building code can be shared, because the newer endpoint takes the same query parameters as the classic one. The IDs cannot be shared: its `project_id` filter accepts only values that begin with `chan_`.

Rows from the newer endpoint also carry `project_status`. The value is `active` or `archived`, and it is `null` once the project has been deleted. A report that lists projects by name needs a fallback label, since `project_name` is `null` for a private project, a deleted project, or one that has no name.

The last table row limits per-user analysis, since user activity can be narrowed to classic projects only. Under that filter, a user's project activity for a given day is counted in exactly one place. If the user sent a chat message in Chat and Cowork unified (the experience that brings Cowork's features into claude.ai chat) that day, all of it goes to `chat_cowork_unified_metrics.chat`. On any other day it goes to `chat_metrics`. The filter also makes `distinct_skills_used_count` in `chat_metrics` come back as `null`, meaning the value is not available.